**POST doesn't always mean Create**

*Experienced with REST, new to Claude Platform on AWS. I mapped every `POST` to a `Create` permission while drafting policies. Safe assumption?*

No. Several resources are updated with a `POST` to their ID route, and that call needs the matching `Update` action in the `aws-external-anthropic` IAM namespace:

```text
POST /v1/agents/{id}                       UpdateAgent
POST /v1/user_profiles/{id}                UpdateUserProfile
POST /v1/organizations/workspaces/{id}     UpdateWorkspace
POST /v1/organizations/external_keys/{id}  UpdateKey
```

For these four resources, look at the path rather than the method. A `POST` to the collection adds a resource: `CreateAgent` for `/v1/agents`, `CreateUserProfile` for `/v1/user_profiles`, `CreateWorkspace` for `/v1/organizations/workspaces`, and `RegisterKey` for `/v1/organizations/external_keys`. A role that holds only `CreateAgent` can add a Claude Managed Agents agent but cannot edit one afterward.